Twenty-eight days is how far back a developer can look at individual sign-ins to an OAuth app in the Claude Console under the Sign in with Claude beta. An entry in that window gives a **Connection ID** only if the sign-in has a sign-in connection, the record of a lasting app-to-account link. The user's `sub` claim from the ID token appears under **Identity**, provided the `openid` scope is present. An Admin finds all of this on the app's **User events** tab.